The spending order in a Claude Console organization that holds two kinds of credit is fixed: included credits first, purchased credits second. Included credits are the monthly Claude API credits that come with a linked Claude Max, Ultra, or Team plan. Purchased credits are those the organization has bought. Covered usage draws on the purchased amount after the included amount has been spent.